**Automating access for the most privileged group**

Farida administers Claude Enterprise for a manufacturing company. Her script places new staff in department groups as it invites them. It works until she includes the group reserved for the IT directors.

She is calling the Claude API's Create Invite endpoint, `POST /v1/organizations/invites`, with `rbac_group_ids`, the list of RBAC (role-based access control) groups to assign when the invite is accepted. That list requires a key with the `write:rbac_groups` scope. The response has HTTP status 400, and `error.details.error_code` is `rbac_group_grants_owner_access`.

This code means that a role attached to a group in the request grants owner access. The API does not add members to such a group, either directly or through an invite. It also does not remove the group's members or delete the group. Farida makes this change in the organization's admin settings in Claude.